The Claude Partner Network is Anthropic's program for organizations that are building an enterprise AI practice, meaning a line of business that delivers AI work to enterprise customers. Anthropic offers partners in the network three kinds of backing: training, technical support, and co-investment. Entry to the Claude Partner Network is by application.